An error message on an Anthropic OpenTelemetry destination does not by itself mean deliveries are still failing, because later successes leave the recorded failure in place. The test is the order of two times. If the latest success, `last_success_at`, comes after the latest failure, `last_error_at`, then a delivery went through after that failure. The failure time is updated in step with its message, `last_error`. All three fields are under `delivery_health.traces` in the Terraform data source `anthropic_beta_telemetry_destination`.